A bakery owner with several branches keeps getting phone calls asking which shop is nearest. She wants a page where people can work that out themselves. According to Mapbox's listing for the Mapbox connector in the Claude marketplace, users can build a store locator. It maps each location together with its 10-minute drive area, the zone around a shop that can be reached within ten minutes by car, and it lets customers search any address to find the closest location. The owner would describe this locator to Claude, and Claude builds it with live Mapbox data. A customer could then type in a home address and learn which branch is nearest.